Each month Ngozi, a finance analyst at an architecture practice, pulls token figures for the firm's agent sessions into a spreadsheet. The overview call gives her two numbers per session, and she wonders whether there are more.

There are, but the list does not include them. In the beta Claude Managed Agents API for Amazon Bedrock, the list of sessions (`GET /anthropic/v1/sessions`) reports usage as `BetaManagedAgentsBedrockSessionListItemUsage`: cumulative token usage for a session, limited to the input and output token counts. To read the other counts, she retrieves the session:

```
GET /anthropic/v1/sessions/{session_id}
```

Ngozi relies on the list for input and output totals and adds a retrieval for each session whose remaining counts she needs.